Three chores are waiting on Tunde, who maintains a few open source libraries: a dependency update, a batch of missing docstrings, and a small bug in a GitHub repository he has never cloned onto his current laptop. His habit is to clone each project, set it up, and finish one chore before touching the next.

Claude Code cloud sessions suit this pile of work. A cloud session runs in a cloud VM that starts from a fresh clone of the repository, so it needs no local setup and can work on a repo Tunde doesn't have on his machine. He can also run multiple tasks in parallel and steer them from any device.

Cloning in Anthropic-hosted environments and creating pull requests both require GitHub. Access covers Pro, Max, Ultra, and Team plans, plus Enterprise users with premium seats or Chat + Claude Code seats.